**I use the Code tab in the Claude Desktop app. Is there a way to have it retry once my session limit resets, and how do I stop it doing that?**

Look at the session-limit card that the Code tab shows when you run out of your plan's session allowance. It has a checkbox labeled **Auto-continue when limits reset**. While the box is checked, the Desktop app retries the interrupted turn after the reset, and the card displays the time of that retry.

Turning automatic continue off takes two steps. Uncheck the **Auto-continue when limits reset** checkbox on the card, and also turn automatic continue off in the Claude Code CLI.